`/ramp` onboards law school clinic students through a walkthrough and practice exercises, but it does not certify a student as ready. The skill, part of the legal-clinic plugin in Anthropic's claude-for-legal repository, lists certification among the things it does not do and states, "The professor decides when a student takes a real case."